Suppose an application already has a custom tool called `wait` and then adds the wait tool so that it can use async tools in the Claude Messages API. Both entries in `tools` now share a name, and the wait tool's name is fixed. The developer picks a different name for the custom tool and updates every past call to it in `messages`. Until that is done, the request fails with the 400 error `Tool names must be unique`, which covers any two tools with one name.